Before counting on 300k output tokens in a batch job, a developer should check the model against the supported list: Claude Haiku 5.5, Claude Sonnet 4.6, Claude Sonnet 5, Claude Sonnet 5.5, Claude Opus 4.6, Claude Opus 4.7, Claude Opus 4.8, Claude Opus 5 and Claude Opus 5.5. For these models, the larger limit is a beta feature of the Message Batches API, enabled with the header `output-300k-2026-03-24`.